# Review: a plugin package before it's uploaded to Cowork

A teammate asked for a review of a plugin, a package that extends what Claude can do in Cowork, before installing it from a file. Their notes on the package:

```
Contents:           2 skills, 1 connector, no agents, no hooks
Uncompressed size:  230 MB
File count:         3,400
Largest skill file: style-reference.md, 2.5 MB
Symbolic link:      glossary.md -> ../shared/glossary.md
```

**Contents: fine.** A Cowork plugin may mix components in any combination, so leaving out agents (specialized subagents that Claude can delegate to) and hooks (scripts run at defined points in a session) is no problem. Skills, which are reusable instructions teaching Claude a workflow, and a connector, which is an MCP server giving access to an external service, make a valid set.

**Size: must change.** The default limit for a plugin package is 200 MB, measured uncompressed. At 230 MB, this package is 30 MB over.

**File count: fine.** 3,400 files is well below the default of 20,000 per package.

**Symbolic link: must change.** Cowork refuses or leaves out symbolic links in an uploaded plugin or skill. Replace `glossary.md` with the real file from `../shared/glossary.md`.

**Large skill file: no change needed.** The in-app skill viewer previews files up to 1 MB, so `style-reference.md` will be listed as "too large to preview". It remains available to Claude at runtime.

Once the size and the link are fixed, select the upload option on the Plugins page and choose the package.